The "Model Context Protocol" part of the Claude Academy course "Claude with Amazon Bedrock" teaches MCP, the protocol's short name. Following an introduction, its lessons cover MCP clients, project setup, defining tools with MCP, the server inspector and implementing a client. It then moves to defining resources, accessing resources, defining prompts and prompts in the client. An MCP review and a quiz close the part.